# How Rate Limits Are Defined for the Claude API

A rate limit caps how much traffic can go through an API in a given span of time. For the Claude API, that cap is not one number shared by every customer. It depends on the usage tier of the organization making the requests.

## Organization and tier

Anthropic sets Claude API rate limits at the organization level, and usage tiers define what those limits are. A usage tier is a level that an organization occupies, and every tier carries two kinds of limits of its own: spend limits and rate limits. Two organizations on different tiers therefore work under different ceilings, both for spending and for the pace of their traffic. Answering the question "what is my rate limit?" starts with identifying which tier the organization is on.

## The three measurements

Claude API rate limits are currently expressed in three key metrics, each counted per minute:

| Abbreviation | Full name | What is counted |
|---|---|---|
| RPM | Requests per minute | The number of requests made |
| ITPM | Input tokens per minute | Tokens sent in as input |
| OTPM | Output tokens per minute | Tokens produced as output |

Input and output tokens have separate metrics, and request count is tracked apart from both. Workloads press on these metrics differently. An application that sends many very short prompts adds mostly to RPM. One that submits long documents adds heavily to ITPM even with few requests, and one that asks for lengthy generated text adds to OTPM. Describing a workload in all three terms gives a fuller picture than counting requests alone, because the organization's tier is what determines the allowance and the Claude API measures usage along each of these three lines.